# Worked example: reading a `scroll` call in the beta Messages API

Suppose a response from the Claude platform's beta Messages API contains this call to the `browser` toolset. The `id` and the numbers are illustrative.

```json
{
  "type": "tool_use",
  "id": "call_01",
  "name": "scroll",
  "toolset_name": "browser",
  "input": {
    "scroll_direction": "down",
    "target": { "type": "coordinate", "x": 400, "y": 300 },
    "scroll_amount": 5
  }
}
```

**The outer block.** Every browser action arrives as a tool use block with `type: "tool_use"`, an `id` string that matches `^[a-zA-Z0-9_-]+$`, an `input` object, a `name` for the action and `toolset_name: "browser"`. A block may also carry `caller`, which tells which party invoked the call: the model directly, or a server tool on its behalf. This example leaves that optional field out.

**The input.** The object under `input` is a `BetaBrowserScrollInput`. It has two required fields, `scroll_direction` and `target`, and two optional ones, `scroll_amount` and `tab_id`. Here the direction is `"down"`; the other allowed values are `"up"`, `"left"` and `"right"`.

**The point.** The target is a `BetaBrowserCoordinateTarget`. It sits 400 pixels from the viewport's left edge and 300 pixels from its top edge. These are viewport pixels, measured in the same frame as a full-viewport screenshot, and the minimum for both `x` and `y` is 0.

**The distance.** A `scroll_amount` of 5 means five scroll-wheel notches. Values from 1 to 10 are valid, so 12 would be out of range. Without the field, the call would use the default of 3 notches.